Five minutes is the time that Claude Academy lists for the eleventh lesson of its 13-lesson course "AI Capabilities and Limitations". That lesson sits between "Steerability" and "When Properties Collide", and it closes the last of the four core topic sections, which are Next Token Prediction, Knowledge, Working Memory and Steerability. Its title is "Try It Out: Steerability".